**Q: What happens if I set Claude Opus 5.6 as advisor and our workspace doesn't satisfy its retention terms?**

The request fails. In the advisor tool (beta), a faster executor model consults an advisor model partway through generation. When that advisor is a Covered Model, as Claude Opus 5.6 is, your organization or workspace has to meet the Covered Model requirement: 30-day data retention, unless the organization qualifies to use these models with zero data retention.

If meeting it isn't possible, change the advisor to Claude Opus 5.5 (`claude-opus-5-5`). That model isn't a Covered Model, and it can advise every executor that Opus 5.6 can.